When a model explains molecular mechanisms or gene interactions, it matters that it says so when evidence is lacking instead of hallucinating an answer. FutureHouse's Skarlinski considered this crucial and said that Claude clearly indicates insufficient evidence, calling it "a very discerning model." That assessment appears in Anthropic's FutureHouse case study, where Claude 3.7 is the one version cited, in a separate comment on orchestration.